**Q: Writing an error handler for Claude's `Invalid signature in thinking block` 400. What should the rescue logic do, step by step?**

There are two one-time recoveries, and the handler can use either.

The first is stripping. Remove the thinking block that the error names and every thinking block after it, leave text and tool calls in place, and resend. Inspect the history first: if it contains `role: "system"` messages or two consecutive messages with the same role, remove every thinking block.

The second is setting `prefix_mismatch_behavior: "drop_block"`. It works only with thinking on, which rules it out for Claude Sonnet 5.5 in `between_tools` mode.

The 400 is caused by replaying edited history with thinking blocks, so after the rescue, keep that conversation append-only.